An engineer building a help assistant for a network-hardware vendor needs the agent to have Anthropic's agent toolset plus a tool of the company's own that searches product manuals. He wonders whether both must be squeezed into one long bracketed list on the command line.

In the `ant` CLI, Anthropic's shell tool for the Claude API, repeatable flags build arrays. Each `--tool`, `--event` or `--message` appends one element, so two tools mean two `--tool` flags:

```sh
ant beta:agents create \
  --name "Hardware Helper" \
  --model '{id: claude-opus-5-6}' \
  --tool '{type: agent_toolset_20260401, default_config: {permission_policy: {type: auto}}, configs: [{name: web_fetch, enabled: false}, {name: web_search, enabled: false}]}' \
  --tool '{type: custom, name: search_docs, description: Search the docs, input_schema: {type: object, properties: {query: {type: string}}}}'
```

The first element is `agent_toolset_20260401`, with its web tools off because this agent doesn't need the web. The second is the custom `search_docs` tool, taking a string `query`. Claude Managed Agents resources are in beta, hence `beta:agents`.